**Which CMEK procedure fits your product?**

Organizations on Claude Enterprise, Claude Platform on AWS, or Claude Models on Google Cloud (Anthropic managed) should follow the setup steps written for their own product when they want to bring an encryption key that they manage. An organization on Claude Platform has a programmatic route: register the key as an external key, validate it, and then attach it to a workspace. Those are three Admin API calls, and together they put a customer-managed encryption key (CMEK) in place. The attach step is permanent.